An operations engineer at a game studio watches jobs for self-hosted Claude sandboxes sit in line and then vanish from it. He wonders which step pulls a job off the line and marks it as begun.

In the Claude API (beta), that step is the Acknowledge Work endpoint, `POST /v1/environments/{environment_id}/work/{work_id}/ack`. A work item is a unit of work in a self-hosted environment. Acknowledging one confirms that it was received, and two things follow: its state changes from `queued` to `starting`, and it is removed from the queue. A job that leaves his queue and shows `starting` has therefore been acknowledged. The pre-built environment worker supplied with the SDKs and CLI performs this call automatically, so he can follow the transition without invoking the endpoint himself.